Subtitles scroll on a lobby screen as Claude writes a long company-history narrative. After each continuation the screen jumps back to the start of the passage, so the developer drops the repeated text everywhere. Now the saved passage begins in the middle.

The repetition is expected with Resumable Messages (Claude API beta, header `resumption-2026-10-08`), which continue a paused turn in a later request. The stream of a resuming request sends the incomplete block again from its start and marks the re-sent output with `replayed: true`.

Treat the screen and the stored block separately. In the display only, skip output that was already shown. Build the block itself from every delta, the incremental pieces of the stream, including the replayed ones. A completed block contains all of its output from every request, so the application never joins two parts of a block.